# Annotated product brief: checking a support assistant against Claude Platform on AWS

A product manager drafted requirements for a support assistant that will be billed through Claude Platform on AWS. An engineer's annotations follow each line.

> *The front end keeps using its OpenAI-style client.*

OpenAI-compatible API endpoints are not available on this platform. Calls should go to the Claude API endpoints, for example through the Python SDK's `AnthropicAWS` client.

> *Chat replies use fast mode.*

Claude Platform on AWS does not offer fast mode, so this line has to go.

> *The assistant reads tickets from our internal MCP server through a tunnel.*

MCP tunnels are currently unsupported here. The only MCP servers that can be used are those exposed over the public internet.

> *Customers sign in with Claude.*

That beta feature is not currently available on Claude Platform on AWS. Supporting it means creating the app in an organization on the first-party Claude API.

> *We may adopt linked billing and workload authorization grants later.*

Both are betas, and both are currently missing from the platform.

> *A weekend agent re-tags the ticket backlog without supervision.*

Claude Managed Agents is available, but an autonomous session has a time limit that sets it apart from the first-party product. Once it has run 6 hours with no user events, it needs reauthentication before it goes on. Any user-role event sent to the session reauthenticates it, so the design needs something that sends one.